**Same request settings, different model, different reasoning behavior**

Swapping only the model ID in a Claude API request, say from `claude-sonnet-5` to `claude-haiku-5-5`, leaves the reasoning configuration unchanged on paper, yet identical handling isn't guaranteed. Both models support thinking, in which Claude works through a problem ahead of its answer, but support doesn't imply uniform treatment of settings. The setting in question is the `thinking` field, and what a given value of it does is defined model by model.